Before lunch, Elena, a marketing analyst, saw Claude write in her Slack thread that it had lost its connection while drafting a campaign summary. When she returns, the note has vanished, and she wonders whether a colleague deleted it and whether she must ask again.

The disappearance is normal behavior in Claude Tag, the way of working with Claude by mentioning `@Claude` in Slack. The disconnect message appears when the machine running the thread's session, the sandbox Claude works in, stops partway through a turn. If that same machine comes back, Claude removes the disconnect message from the thread, and Elena has nothing to do. The outcome differs when Claude restarts on a fresh machine: in that case it keeps the message and edits it to say that it restarted and will re-check its work.